**Q: I'm drafting an email to a customer who will hold their own bucket for Enterprise Frontier Safeguards. I'd like to avoid three rounds of back and forth. What details should I ask them for?**

Ask for a new bucket name and the region for the bucket, plus the identifier for their cloud account. That last part depends on the storage service:

- **Amazon S3:** their AWS account ID.
- **Google Cloud Storage:** both their Google Cloud project number and their project ID.

On Google Cloud, request the two values explicitly, since one without the other leaves you short. These details are what you need from the customer to register the bucket for Enterprise Frontier Safeguards (EFS), currently in beta on Claude Platform. The name should be a new one, for the bucket that the customer will create.